**Q: I assume GL Reconciler needs Excel open to produce a workbook, so it can't make one in a managed-agent session. Correct?**

That assumption is mistaken. The GL Reconciler plugin for Claude includes a skill for exactly this case, called `xlsx-author`. It produces a .xlsx file on disk in headless fashion, meaning that it writes the file instead of driving a live Excel workbook. The skill is meant for managed-agent sessions with no open Office app, so the output is a saved spreadsheet file rather than edits made inside a running copy of Excel. It is one of the plugin's four skills, alongside `audit-xls`, `break-trace` and `gl-recon`.